When a chart or interactive diagram in Claude's reply looks crowded, a short message asking Claude to clean up the formatting is the thing to try. In most cases the layout is corrected in Claude's following turn. This applies to inline visuals, the diagrams Claude streams into its answer during a chat.